An email client has two Claude features that share one request builder: long replies and short subject-line suggestions. The subject lines run on Claude Haiku 5.5. Once the builder starts attaching a list of backup models to every call, only the subject-line feature breaks, with a 400 `invalid_request_error`:

```text
'{model}' does not support the `fallbacks` parameter.
```

The `fallbacks` parameter controls server-side fallback, a Claude API beta (header `server-side-fallback-2026-07-01`) that retries a refused request on another model. Some models have no fallback models, and Claude Haiku 5.5 is one of them. Listing fallback models for such a model produces this error.

The developer changes the builder to remove `fallbacks` from the Claude Haiku 5.5 requests. If one of those requests is refused, the email client does the retry in its own code.